One entry on the **Certificates** list of a locksmith dispatch company's Claude Enterprise MCP tunnel matches none of the fingerprints that the developer collected, and no teammate remembers adding it. The Owner offers to revoke it and move on.

An unaccounted-for certificate authority (CA) calls for a defined sequence instead. The developer and an Owner follow the "Revoke an unused certificate" procedure together. It begins by ruling out an old CA that one of the installs still serves.

If the CA remains unexplained after that check, the team also follows the procedure for responding to a compromised MCP tunnel. This holds even when the Owner has already revoked the CA. A setup token's holder can add a CA until the token is revoked or expires, and revoking the token doesn't remove what it added.